The `scope` field in the local Microsoft 365 connector's `managedMcpServers` entry accepts only scopes that the connector can use. Claude Desktop checks the names at configuration load. If one of them is unrecognized, the entry is rejected as a whole, including its valid scopes, and the connector does not appear. An error in the app's main log lists the scope names that are valid.